**JIT provisioning with group mappings: removal at next login**

JIT provisioning creates a person's Claude account on their first single sign-on (SSO) login, and group mappings tie Okta groups to Claude roles or seat types. When the two are used together, with Enable group mappings turned on, a user whose sign-in includes no mapped group is removed from the organization at their next login. Leaving the Group Attribute Statement named "groups" out of the Okta SAML app triggers this, because sign-ins then reach Claude with no group information at all.